A property-management company exposes its maintenance tickets to Claude through its own MCP (Model Context Protocol) server. When a lookup fails, the developer compares timestamps between server logs and Claude API traces to guess which request caused it.

Claude API tracing, the export of OpenTelemetry spans to a configured destination, removes the guessing. Since December 15, 2026, it covers the requests and notifications that the API sends to MCP servers, such as:

```
initialize
tools/list
tools/call
```

Each one has an MCP client span, both on the Messages API and in Claude Managed Agents sessions.

The link to the server side is `traceparent`, the trace-context value that the server receives. It references the MCP client span for that request or notification. If the developer records `traceparent` in the ticket server's logs, each log entry can be matched to the exact span in the trace.